**Building Software Outside Traditional Engineering: Anthropic's 2025 Account of Claude Code**

On July 24, 2025, Anthropic published "How Anthropic teams use Claude Code," an article drawn from interviews with employees across the company. Claude Code is an agentic coding tool, a category that Anthropic described as helping developers accelerate workflows, automate repetitive tasks and tackle complex programming projects. From the interviews Anthropic concluded that agentic coding does more than speed up traditional development. In its words, agentic coding is "dissolving the boundary between technical and non-technical work, turning anyone who can describe a problem into someone who can build a solution."

Three of the cases it reported illustrate the claim.

Lawyers supplied the first. Anthropic's Legal team created prototype "phone tree" systems whose purpose was to help team members connect with the right lawyer at Anthropic. The company presented these prototypes as a demonstration that a department could build custom tools without traditional development resources.

The second came from marketers. The Growth Marketing team built an agentic workflow that took in CSV files holding hundreds of ads, picked out the underperformers and generated new variations within strict character limits. Two specialized sub-agents did the work, and Anthropic reported that the system produced hundreds of new ads in minutes instead of hours.

In the third case, data scientists worked in a language they had not mastered. Although not fluent in TypeScript, they used Claude Code to build entire React applications for visualizing the performance of RL (reinforcement learning) models. Their method was one-shot prompting, a single prompt for the whole job, carried out in a sandbox environment. Given the simplicity of the task, they handled an insufficient first result by making slight tweaks to the prompt and trying again.